Treat `narrative.md` as a snapshot, not a log. In the `/claude-api hillclimb` loop for improving a Claude-powered app against a fixed eval, the file is overwritten in full after each scored round, so it always tells the story as it stands now. Its layout has two parts in a fixed order. The current status table, with one row per round, comes first, and the summary paragraph about the winning variant follows below it.